**Finding Claude Code plugins you no longer use**

A plugin that you have stopped using can keep adding startup cost and context cost in Claude Code, which makes it a candidate for disabling or uninstalling. To find such plugins, open `/plugin` in a session, switch to the **Installed** tab, and look for the header named **Not used recently**, where the unused ones are shown.